An in-house lawyer at a construction company wants AI to help read vendor agreements. Today they are short and similar, but she expects them to get more complicated, and she wonders how the tool could grow with them.

Anthropic's "Building Effective AI Agents" guide sketches such a path in an illustrative example. A contract review system might start as a single agent using legal skills. Skills give an agent deep domain expertise without the complexity of coordinating several agents, which suits a single field with established workflows.

As complexity grows, the guide says, the system could evolve into a multi-agent system. Separate agents would handle contract analysis, risk assessment and compliance checking, each with its own specialized Skills. Following this example, the lawyer would begin with one agent and divide the work among those three roles as the agreements became more complex.